**Seeing token usage per Slack channel**

An admin who wants to know which Slack channels drive token usage can group the report by channel, keeping in mind that a null does not always mean the usage came from outside Slack. Some usage of Claude Tag, the Claude product in Slack, has no recorded channel, and usage logged before channel attribution was enabled has none either. The breakdown comes from the beta Claude API endpoint `GET /v1/organizations/analytics/usage` with `group_by[]=slack_channel_id`, which is the only way to populate `group.slack_channel_id`. Organizations with HIPAA readiness enabled cannot use this endpoint.